**`ResilientRTMSConnection` (Zoom plugin, RTMS bot example)**

`ResilientRTMSConnection` is a JavaScript class in the RTMS bot example of the Zoom plugin, kept under `partner-built/zoom-plugin` in Anthropic's knowledge-work-plugins GitHub repository. RTMS stands for Real-Time Media Streams. The class handles mid-stream reconnection. Its constructor takes `rtmsInfo` and `config`, and each instance holds the signaling WebSocket (`signalingWs`), the media WebSocket (`mediaWs`) and a `reconnectionAttempt` counter that starts at 0.

```javascript
constructor(rtmsInfo, config) {
    this.rtmsInfo = rtmsInfo;
    this.config = config;
    this.reconnectionAttempt = 0;
    this.signalingWs = null;
    this.mediaWs = null;
}
```